**Q: All my tools return in under a second, so I have no use for waiting. I do like `status: "failed"` better than `is_error`. Is it reserved for async calls on the Claude Messages API?**

It isn't reserved. The first `tool_result` of any tool that your application runs can carry `status: "completed"` or `status: "failed"`, and such a call doesn't need the wait tool in `tools`. The wait tool (type `wait_20261101`) is what Claude calls to pause until a slow result arrives, and a request must have it when its `messages` contain a running result or a late result.

```json
{ "type": "tool_result", "tool_use_id": "toolu_01", "status": "failed", "content": "No order matches that number." }
```

Three limits apply: a block can't have both `status` and `is_error`, a `failed` result needs non-empty text, and batch processing allows no `status` field.